**Does `Anthropic.Mcp` follow the main C# package to Apache 2.0?**

I'm moving the `Anthropic` package of the Claude C# SDK to 13.0.0 for API version `2026-10-21`, and I know that release is Apache 2.0. Our solution also references `Anthropic.Mcp` and `Anthropic.Foundry`. What is their license story?

**Answer:** They move from the MIT License to the Apache License, Version 2.0 too, and the version that marks the change is their own 1.0.0 release. The full set is `Anthropic.Bedrock`, `Anthropic.Vertex`, `Anthropic.Foundry`, `Anthropic.Aws`, `Anthropic.GoogleCloud`, and `Anthropic.Mcp`. Versions before 1.0.0 stay under MIT. Version 1.0.0 of each needs `Anthropic` 13.0.0, so upgrade them together with the main package.